**We'd like one slash command that acts differently for prod than for our other environments. Is there a pattern for that in Claude Code plugins?**

The "Environment-Aware Command" example in the plugin-dev command-development skill covers it. The file `commands/run-checks.md` adapts its behavior to the environment passed as the first argument, `$1`:

```markdown
---
description: Run environment-appropriate checks
argument-hint: [environment]
allowed-tools: Bash(*), Read
---

Environment: $1

Load environment configuration: @${CLAUDE_PLUGIN_ROOT}/config/$1-checks.json

Determine check level: !`echo "$1" | grep -E "^prod$" && echo "FULL" || echo "BASIC"`
```

The argument is used in two ways here. It selects the configuration file, since the `@` reference loads `$1-checks.json` from the plugin's `config` folder. It also sets the check level through inline bash: exactly `prod` yields "FULL", and any other value yields "BASIC". The allowed tools are `Bash(*)` and `Read`.